**`/login` for selected-model errors before Claude Code v2.1.206**

`/login` is the fix for one cause of "There's an issue with the selected model" on Claude Code versions before v2.1.206. On those versions, an expired claude.ai login that could no longer be refreshed made every model fail with that error. The message normally means that a model name is unrecognized or that the account lacks access, but in this case the expired login was the cause.